**Why does adding `display` break my request when thinking is disabled?**

*Our wrapper always attaches `"display": "omitted"`. It 400s on Claude Sonnet 5 with thinking off.*

The Claude Messages API rejects that pairing. The `display` field, which chooses the text that thinking blocks hold, returns a 400 error when `thinking.type` is `"disabled"` or `"between_tools"`. Have the wrapper attach it only for `"adaptive"` or `"enabled"`, and send the bare object to turn thinking off on Claude Sonnet 5:

```json
{"thinking": {"type": "disabled"}}
```

A related point matters for parsing: no `display` value guarantees a thinking block. If Claude skips thinking on a request, the response has no such block at all, so your code should not expect even an empty one.